**Q: What do I see after running an update in the corporate-legal integration-management skill?**

After any update, the integration-management skill in Anthropic's corporate-legal plugin has Claude show a summary: the number of items updated, each status change from old to new, and any new flags. The skill's template reads:

```
Updated [N] items.

Changes:
  CON-003 Salesforce: not_started → obtained
  W-014 Entity rationalization: in_progress → complete

New flags:
  CON-007 [Counterparty]: refused — PA obligation may be unmet. Consider:
  outside counsel review of indemnification claim. ⚠️
```

PA stands for purchase agreement. The sample flag covers a refused consent that may leave a purchase agreement obligation unmet, and it suggests considering outside counsel review of an indemnification claim.